**One option costs more and scores lower than another**

Among several tested Claude API configurations, one may be both pricier per task and weaker on the eval than a rival, and it can be set aside. A chart makes such cases visible: place score on one axis and cost per task on the other, with one point per configuration. The points left after the outclassed ones are removed form the Pareto frontier, and the configuration to cut over to is chosen from it.